**An agent session that went quiet partway through a task**

A Claude Managed Agents session may stop issuing model requests while work remains. If it was given a budget, the hard spending cap available since August 7, 2026, it may have used that amount up. In that case the session is paused, and either of two actions sets it running again: removing the budget or changing it. The stop reason that confirms this situation is `budget_reached`.